**A pull request showed up in our repo that Claude apparently made from Slack. How do I figure out who asked for it?**

Follow the link on it. With Claude Tag, the beta Slack integration on Team and Enterprise plans, every action can be traced inside the tool where it took place. On GitHub, commits and pull requests list the **Claude GitHub App** as their author and include a link back to the Slack thread that kicked off the work. Open that thread to read the exchange that led to the change. The same principle holds in Slack itself: anything Claude posts there comes from the Claude app in Slack.